**Q: My Claude Code status board calls an MCP connector, and publishing it triggered a permission prompt. Why this one?**

The publish declared runtime capabilities for the page. An artifact is a live page Claude Code publishes to claude.ai, and runtime capabilities are things such as connector calls or file downloads. Whenever a publish declares capabilities like these, Claude Code asks you before that publish. Your board pulls data through a connector, which puts it in this category, and a page offering file downloads would be treated the same way. The rule holds outside `bypassPermissions` mode, and in auto mode the classifier reviews the publish instead of prompting you.